The outreach-composer skill in Anthropic's Small Business plugin defines a personalized email as one that could only have been sent to that person, not a template with the company name merged in. It has Claude find a hook, a specific reason for contacting each prospect, and ranks hooks from strongest to weakest: (1) a buying signal from `lead-finder`, such as a permit filed, a location opened or a role posted; (2) a shared connection or customer; (3) something specific about the prospect's business the owner can genuinely speak to; (4) a relevant result the owner produced for a similar customer.